Privileged strategy stays out of the subject line of a demand letter, which goes to the counterparty, and that line stays short. This is how the Re: line is specified by `/demand-draft`, the demand letter drafting skill in the litigation-legal plugin of Anthropic's claude-for-legal repository, whose wording for it is "concise; does not reveal privileged strategy".